# Troubleshooting: Claude doesn't use my skill in a Claude Agent SDK session

**Symptom.** A skill (a `SKILL.md` file that gives Claude a specialized capability) exists on disk, but Claude never invokes it in a Python or TypeScript Agent SDK session.

**Background.** The SDK finds skill metadata at startup, once filesystem settings have loaded, and reads a skill's full content when Claude invokes it. Which locations it reads depends on `settingSources` in TypeScript or `setting_sources` in Python. Work through these checks.

**Check 1: is the skill in a location that gets scanned?** With default `query()` options, the user and project sources both load. That makes three places available:

- `~/.claude/skills/`
- `<cwd>/.claude/skills/`
- `.claude/skills/` in any parent of `<cwd>`, as far up as the repository root

**Check 2: does the skill sit in another directory?** Pass that directory through `additionalDirectories` (TypeScript) or `add_dirs` (Python). The SDK hands each one to Claude Code as `--add-dir`, and `<dir>/.claude/skills/` then falls under the project source.

**Check 3: did you override the setting sources?** An explicit value has to name what you want to keep. `'project'` keeps project skills and skills from added directories, while `'user'` keeps your personal ones. A skill in an added directory needs `'project'`, so a list containing `'user'` alone won't cover it. As an alternative, the `plugins` option loads skills from a specific path.

**Check 4: is there an explicit `tools` list?** Setting the `skills` option adds the enabled skills to `allowedTools` for you, but a `tools` list that you pass yourself needs `"Skill"` among its entries. Add it so Claude can invoke skills.